A browser should not be shut down while one of Claude's calls is still operating it. Drivers subclassing the beta class `BetaAbstractBrowserToolset20260801` avoid that through ordering: the parent class's cleanup runs first, and your automation backend's cleanup runs second. Python writes the first step as `super().close()`, TypeScript as `await super.close()`. Both steps go inside the driver's `close()` override.

```typescript
override async close(): Promise<void> {
  await super.close();
  if (!this.backend.closed) {
    await this.backend.close();
  }
}
```